**Preconditions for setting a customer's key or bucket with the data controls API**

The data controls API (beta) sets an end customer's own key or bucket on their user profile for Enterprise Frontier Safeguards (EFS) on Claude Models on Google Cloud (Google managed). Two things must happen before a platform can use it that way. The end customer proves that they own the Google Cloud project holding the key or bucket, and Anthropic approves the end customer. Until both are done, an attempt to set the key or bucket returns a 400 error.